# Design note: which settings file decides a model key in Claude Code

Claude Code reads user settings (`~/.claude/settings.json`), project settings (`.claude/settings.json`), local settings (`.claude/settings.local.json`) and managed settings that an organization deploys. Three model-related keys are valid in all four places, yet each has its own rule about which value counts.

**`enforceAvailableModels`.** This Boolean applies the `availableModels` allowlist to the **Default** option in the `/model` picker. Once an organization deploys any managed settings at all, Claude Code takes the key from the managed source only. Copies in user, project or local files are then ignored.

**`fallbackModel`.** This key lists backup models for times when the primary model is overloaded or unavailable. It is an exception to the merging that most array settings get. The highest-precedence file that defines it supplies the full chain. A project value of `["claude-sonnet-5"]` combined with a user value of `["claude-haiku-4-5"]` produces `["claude-sonnet-5"]` and nothing more. At most three distinct allowed models are kept, and the rest of the list is ignored.

**`effortLevel`.** This key sets a default reasoning effort. In the user file it is ignored for Opus 5.5, Sonnet 5.5, Haiku 5.5, Fable 5.2 and newer models. A default for every model therefore belongs in project, local or managed settings, or in what you pass with `--settings`. A per-model saved level also competes with it. Running `/effort` with `low`, `medium`, `high` or `xhigh` interactively on your machine saves that level for the active model under `modelSettings`, and within one file the saved level wins over `effortLevel`. Before v2.1.251, the command wrote `effortLevel` itself.